# How to work with address books in the Zoom Contact Center API

The steps below use the Address Books tag as listed in `contact-center.md`, the endpoint inventory of the partner-built Zoom plugin for Claude.

**1. Confirm scopes first.** The inventory notes that Zoom defines scope names operation by operation, frequently with granular names. Look up the exact scopes on each operation's API Hub page before implementing the calls.

**2. List or create address books.** One path serves both actions.

```
GET  /contact_center/address_books    listAddressBooks
POST /contact_center/address_books    createAddressBook
```

**3. Manage a single book.** Send GET to read, PATCH to update or DELETE to remove `/contact_center/address_books/{addressBookId}`.

**4. Handle contacts.** Contact paths are nested under the book's ID.

```
GET  /contact_center/address_books/{addressBookId}/contacts    listContacts
POST /contact_center/address_books/{addressBookId}/contacts    createContact
```

To act on one contact, use GET, PATCH or DELETE on `/contact_center/address_books/{addressBookId}/contacts/{contactId}`.

**5. Manage custom fields.** These live under `/contact_center/address_books/custom_fields`, with operations to list, create, get, update and delete. The custom fields of one particular contact come from a path that contains no address book ID:

```
GET /contact_center/address_books/contacts/{contactId}/custom_fields
```

**6. Manage units.** Address book units have the same five operations, under `/contact_center/address_books/units`.

Books, contacts, custom fields and units have five operations each. Adding the call that lists a contact's custom fields brings the tag to its total of 21.